**Keeping a remote control connection running**

Remote control setup for Claude Science asks whether to keep the connection running. On a Linux machine, answering yes keeps it connected after you close the terminal. A Mac or WSL (the way a Windows PC connects as a remote machine) works differently: leave the terminal open to stay connected, and run the setup command again after a restart.